GitHub repository permissions are the part of an @Claude identity profile that grants the session read access, and optionally write access, to specific GitHub repositories. An identity profile is a named, reusable policy bundle, and more than one can apply to a session. In that case, the `config-guide` skill of the `claude-tag-troubleshoot` plugin says, the effective set is the union across every profile that applies. The skill's file `github-and-instructions.md` covers how this interacts with the agent scope's default source repos.